**Code review: a Python retry rule for a Claude workspace with a customer-managed key**

The service under review calls the Claude Messages API in a Claude Platform workspace encrypted with a customer-managed key (CMEK), a key kept in the team's own key management service (KMS). The team has CMEK through Enterprise Frontier Safeguards, which is in beta. The helper below takes an HTTP status and error code that the caller has already extracted.

```python
def should_retry(status: int, code: str) -> bool:
    if code == "cmek_key_unreachable":
        return False  # permanent; Anthropic will email us
    return status == 503
```

**Comment 1: this error is retryable.** The Messages API answers with a 503 and the code `cmek_key_unreachable` when the KMS holding the workspace's key can't be reached. Those requests can be sent again, so the early `return False` discards work that could succeed later.

**Comment 2: no email is coming.** Anthropic usually emails when a key is revoked or disabled. For an unreachable KMS, nobody is told. This branch should raise the team's own alert.

**Comment 3: the first error may lag the cause.** Requests can succeed for up to an hour after the KMS becomes unreachable, and only then start failing. The alert text should tell the on-call engineer to look back that far, and should name the fix: restore access to the KMS.

**Comment 4: leave batches out of this.** The Message Batches API does its own retrying until the key is available or the batch expires, so this helper belongs only on the Messages path.

Suggested version:

```python
import logging

def should_retry(status: int, code: str) -> bool:
    if status == 503 and code == "cmek_key_unreachable":
        logging.error("CMEK unreachable: restore access to the KMS")
    return status == 503
```